**Workflow Recovery pattern**

Workflow Recovery is a pattern for handling interrupted Claude Code slash-command workflows, described in the advanced-workflows reference of the plugin-dev command-development skill in Anthropic's claude-plugins-official repository. A resume command with `allowed-tools: Read` loads the workflow's `.local.md` state file and shows the start time, the environment and the last completed step. It then asks the user to choose one of three options.

```markdown
State file: @.claude/plugin-name-workflow.local.md

**Workflow found:**
- Started: [timestamp]
- Environment: [env]
- Last completed: [step]

**Recovery options:**
1. Resume from last step
2. Restart from beginning
3. Abort and clean up

Which would you like? (1/2/3)
```